A graduate student in oceanography, Leila, writes analysis scripts between lab sessions and has no patience for memorizing another tool's syntax. A labmate suggested an AI reviewer for Claude Code, and she asks what she would actually have to type.

With the Optibot Code Review plugin, she asks Claude in natural language. Its listing suggests prompts like these:

```
review my changes with optibot
use optibot to compare my branch against main
run optibot review on this diff file
```

The three prompts line up with the plugin's three review modes. The first suits uncommitted local changes, the second compares her working branch with a base branch called main, and the third analyzes a standalone diff file, which records a set of code changes. When her labmate sends over a diff, Leila would use the third prompt.